During code review at a language-learning startup, someone notices that the streaming loop hands an event to the SDK's text assembler only inside the branch for partial fragments. For live previews in Claude Managed Agents, that placement is wrong. The Anthropic Go SDK's `anthropic.BetaManagedAgentsEventAccumulator`, which assembles deltas (message fragments) into running text, is given every event on the stream through `acc.Accumulate(event)`. The call belongs at the top of the loop, ahead of any filtering by type.

```go
var acc anthropic.BetaManagedAgentsEventAccumulator
for stream.Next() {
    event := stream.Current()
    acc.Accumulate(event) // every event, whatever its type
    if event.Type == "event_delta" {
        fmt.Println(acc.AgentMessageText(event.EventID))
    }
}
if err := stream.Err(); err != nil {
    panic(err)
}
```

Only the read of the text so far depends on an `event_delta`. The `stream` here was opened by `client.Beta.Sessions.Events.StreamEvents` with `EventDeltas: []anthropic.BetaManagedAgentsDeltaType{"agent.message"}`.